Marisol is preparing ads for a new line of hiking socks, but the stock has not arrived yet. She wants to get the campaigns built this week and worries that an automated assistant might switch them on before she is ready.

The Adspirer Retail Media Ads plugin, found on the Claude marketplace, creates new campaigns in a paused state. Its listing puts the arrangement this way: "You set the strategy and approve the moves — new campaigns start paused, so nothing goes live without you." Marisol can have the plugin build her Amazon Ads or Walmart Connect campaigns now, knowing they begin paused. Deciding the strategy remains her job, each move needs her approval, and by the listing's account the campaigns do not go live without her.